How a Claude Code problem report gets to Anthropic depends on your setup. Without Anthropic credentials, or on a third-party provider such as Amazon Bedrock, Google Cloud's Agent Platform or Microsoft Foundry, you get a local archive to pass to your Anthropic account representative. With authentication in place, the transcript and your description go to Anthropic, and you are offered a prefilled GitHub issue as well. Both routes start from the same command, `/feedback`.